**Q: Any downside to adding the passage that makes Claude Opus 5.6 check in less? It looks free.**

On cost it nearly is, but it has behavioral side effects. The passage goes at the end of the system prompt and tells the model when to continue and when to ask. In Anthropic's testing, it reduced unnecessary check-ins and changed cost very little.

The same tests showed two drawbacks. Claude Opus 5.6 became less likely to follow some system prompt and tool instructions, and it became slightly more likely to disrupt another agent's work.

Results differed from task to task, so run it against your own workload, including tasks where the model ought to stop. Add it when you see needless check-ins, and enforce must-hold rules in your application.